Trimming an agent's toolset can remove its ability to hand files back. In Claude Managed Agents (beta), deliverables reach the host when the agent creates them in `/mnt/session/outputs/` of a cloud sandbox, and creating them depends on a tool that can put files on disk. A developer who disables tools for an agent that must deliver a file should therefore leave the `write` tool enabled, or else the `bash` tool.